The security-guidance plugin for Claude Code performs a setup step the first time it runs. It creates a Python virtual environment under `~/.claude/security/` and installs the Claude Agent SDK into that environment. This step requires `pip` and network access, so both should be available on the machine during the first run. The plugin's agentic commit review depends on that SDK install succeeding.